`client.beta.environments.delete` (Python and TypeScript) and `client.Beta.Environments.Delete` (Go) both call DeleteEnvironment in Claude Managed Agents (beta). The operation deletes the environment named in the path, and the response status is HTTP 204. It is a separate operation from archiving, which leaves the environment in a read-only state.

```http
DELETE /v1/environments/{environment_id}
anthropic-version: 2026-10-21
anthropic-beta: managed-agents-2026-04-01
x-api-key: <key>
```